Building a Console quickstart template such as `deep-researcher` with the `ant` CLI can be done from inside Claude Code since version 2.1.290. So can turning a web page's description of a Managed Agents pattern into `ant apply` files. Both jobs go through one slash command, which takes either the quickstart's name or the page's URL as its argument. For the `deep-researcher` template, the command is:

```
/claude-api managed-agents-onboard deep-researcher
```